Release notes that are tailored and current, technical documentation produced in seconds, and shared context for team meetings that nobody has to prepare by hand are three outputs that Anthropic's case study on LaunchNotes credits to a single product. That product is Graph, the company's developer productivity solution, which uses Claude in Amazon Bedrock as its foundation.